**Where to start when improving a Claude prompt**

Someone who wants better output from Claude and can revise only one part of a prompt should look at how the prompt begins. Everything later in the request builds on the stage set by the opening words, so a strong start can improve results dramatically. For that reason, Claude Academy's "Claude with Amazon Bedrock" course calls the first line the most important part of the entire request.